# Questions and answers: comparing context strategies with the Claude Cookbook research agent

These answers concern the Python notebook on context engineering in the Claude Cookbook, published March 20, 2026. It compares compaction (summarizing the conversation), tool-result clearing (dropping old tool outputs) and memory (notes kept in external storage) on the Claude API.

**Does each strategy need its own agent code?**
No. A single function, `run_research_session`, serves baseline, compaction, clearing and memory runs. Its `context_management`, `betas` and `memory_handler` arguments are all optional, and `max_turns` is 12 unless you change it.

**Can a clearing or compaction run use the memory tool?**
In the notebook, those runs and the baseline do not receive it. The spec `{"type": "memory_20250818", "name": "memory"}` enters the `tools` list only when a memory handler is supplied.

**What does the loop keep from each response?**
Four kinds of block go into the assistant message for the next request:

- `text`
- `tool_use`, with `id`, `name` and `input`
- `thinking`, with `thinking` and `signature`
- `compaction`, with `content`

**What happens if a run outgrows the context window?**
The session ends without a crash. The API call sits in a `try` block that catches `anthropic.BadRequestError`, which the loop takes to mean that the window was exceeded or that a similar input-too-large error occurred. It sets `hit_limit` to `True` and breaks, and the flag comes back in the session result.

**How far can the list of cleared files be trusted?**
The helper `show_cleared_reads` reconstructs the sequence of tool uses and marks the file reads that clearing removed from context. It looks only at the boundary of the last clearing event. After several clearings, files that were cleared and then re-read can be misclassified.